A team that wants to hand work to Claude from Slack, just as it would mention a coworker, is looking for Claude Tag. Someone tags Claude in a channel, and Claude takes on the request and carries it through in the thread. To do that work, Claude has its own accounts in the team's tools. Claude Tag needs a Team or Enterprise plan.